**How the tool runner orders browser actions**

The tool runner in the Anthropic Python SDK (`client.beta.messages.tool_runner`) executes the browser toolset actions of a turn one after another, in the order they appear. At the first action that fails or is refused, it stops, and the later browser actions of that turn are not run. The stop applies only to members of `browser_toolset_20260801`. Any other tools called in the same turn still execute.